**Migration checklist: a quiz grader moving to Claude Haiku 5.5 (Python SDK)**

The grader used to call Claude Opus 4.5 with the prefill `The answer is (`, an `assistant` message placed last so that Claude would continue it, and `max_tokens` of `1`. Claude Haiku 5.5 returns a 400 error for a prefill, so confirm each item before release.

1. The model is `claude-haiku-5-5`, and the trailing `assistant` message is gone.
2. The system prompt (the `system` field) asks for the answer's letter alone.
3. `max_tokens` covers the entire response. Claude Haiku 5.5 has thinking on by default, and on such models thinking tokens count toward `max_tokens` too.
4. The letter comes from the `text` block, selected by type, because a `thinking` block can precede it.
5. No code joins the letter to `The answer is (` any longer.
6. The code validates the text. A prefill fixed the opening of the response, but a system prompt instruction gives no such guarantee.

```python
import anthropic

message = anthropic.Anthropic().messages.create(
    model="claude-haiku-5-5",
    max_tokens=1024,
    system="Reply with only the letter of the correct answer.",
    messages=[
        {
            "role": "user",
            "content": "Which planet is closest to the Sun? (A) Mars, (B) Mercury, (C) Venus",
        }
    ],
)
letter = next(block.text for block in message.content if block.type == "text").strip()
if letter not in ("A", "B", "C"):
    raise ValueError(f"Unexpected answer: {letter}")
```

The system prompt also replaces prefills used elsewhere in the grader. Describe a non-JSON format there, or ask there for a direct answer when the aim is to drop a preamble, and check those responses in code as well.